**`ValidateArchive` and `ValidateRepository` in the Anthropic Go SDK (beta)**

`ValidateArchive` and `ValidateRepository` are the two validation methods on `client.Beta.Organization.PluginMarketplaces`, the Anthropic Go SDK's beta service for organization plugin marketplaces. `ValidateArchive` calls POST /v1/organizations/plugin_marketplaces/validate_archive, and `ValidateRepository` calls POST /v1/organizations/plugin_marketplaces/validate_repository. Their arguments are only a context and a params value, with no marketplace ID. Each returns `*anthropic.BetaPluginMarketplaceValidationReport` and an error.

```go
// anthropic.BetaOrganizationPluginMarketplaceValidateArchiveParams
report, err := client.Beta.Organization.PluginMarketplaces.ValidateArchive(ctx, archiveParams)

// anthropic.BetaOrganizationPluginMarketplaceValidateRepositoryParams
report, err = client.Beta.Organization.PluginMarketplaces.ValidateRepository(ctx, repoParams)
```